Viktor, a platform engineer, routinely kept a couple of dozen idle Claude Code jobs around. After an update he noticed that they moved to the new version slowly, a handful at a time, and he wondered whether to restart each one manually.

These jobs were background sessions, conversations that run without a terminal attached and are listed in agent view (`claude agents`, in research preview). Their processes are stopped and restarted by a component called the supervisor. Earlier versions moved idle sessions onto a new version at a rate of a few per minute. Claude Code v2.1.206 changed that: after the supervisor restarted into a new Claude Code version, it began restarting the remaining idle background sessions onto that version in the background. The change concerned idle sessions specifically, and it took effect once the supervisor itself had restarted into the new version.